**Q: I've used Claude Code for a long time. As I recall, tool output only goes to disk above 100K characters, and I need `CLAUDE_BASH_NO_LOGIN=true` to skip the login shell. Still accurate?**

Both recollections describe behavior before Claude Code 2.1.51. That release lowered the threshold: tool results larger than 50K characters are persisted to disk, where the limit was previously 100K. The changelog says this reduces context window usage and improves conversation longevity.

Version 2.1.51 also made BashTool skip the login shell (the `-l` flag) by default when a shell snapshot is available, which improves command execution performance. Previously that required setting `CLAUDE_BASH_NO_LOGIN=true`. The new default is conditional on a shell snapshot being available.